# Risk Register: Enterprise Frontier Safeguards Setup on Claude Platform

This register is for a company that Anthropic has approved for Enterprise Frontier Safeguards (EFS, in beta) and that is about to finish setup in the Verification Portal, Anthropic's site for applying to programs.

**R1. Accepting terms that the company doesn't need.**
Acceptance is required for EFS or for Enterprise Data Controls. It isn't required for the data retention exemption, which lets organizations that already have Legacy zero data retention use supported Covered Models (models that require data retention) under it. Eligible **Internal use** organizations get the exemption with or without the terms.
*Control:* write down which of the three the company needs.

**R2. Accepting without knowing the effects.**
A single set of terms covers both EFS and Enterprise Data Controls, and the company can't withdraw its acceptance itself. The step also includes confirming the program requirements.
*Control:* learn first what getting access changes for the linked organizations.

**R3. Linking the wrong organization, or missing one.**
The company can't undo a link on its own. An organization that isn't linked to the company in the portal can't use EFS.
*Control:* fix the list of organizations to link and to create before starting.

**R4. Counting on a new organization after skipping the terms.**
The portal usually creates a newly picked organization as the terms are accepted. **Finish without terms**, or **Cancel** where that button is absent, creates none.
*Control:* plan no work in the new organization if the company leaves the terms unaccepted.

**R5. Losing progress by postponing acceptance.**
This risk is low. Both exit buttons preserve the use marked for each organization, and the terms can be accepted later.